**Exam question with model answer: streaming formats in Claude Managed Agents**

*Question.* A developer has code that assembles text from Messages API streaming by watching for `content_block_delta`. They point it at a Claude Managed Agents (beta) session stream with live previews enabled, meaning that assistant text is sent in pieces while the model generates it. The stream contains these two events:

```json
{"type": "event_start", "event": {"type": "agent.message", "id": "sevt_01abc..."}}
{"type": "event_delta", "event_id": "sevt_01abc...", "delta": {"type": "content_delta", "index": 0, "content": {"type": "text", "text": "Here is the summary"}}}
```

(a) Explain why the code displays nothing. (b) Say what each event does. (c) Name the options for fixing the code.

*Model answer.*

(a) Live previews use their own wire format. The text travels in events of type `event_delta`, and the delta inside has the type `content_delta`. A check for `content_block_delta` never matches, so a Messages API accumulator cannot be reused unchanged.

(b) The first event announces that an `agent.message` with the given `id` is coming. The second continues that preview: `event_id` points to the announced message, `delta.index` is `0`, and the fragment "Here is the summary" sits at `delta.content.text`.

(c) In Python, TypeScript or Go, the SDK includes an accumulator helper that collects the fragments and swaps them for the buffered `agent.message`, the complete event sent after the model request finishes. In any other SDK, the developer writes that accumulate-and-reconcile logic by hand against the generated event types.

*Marking note.* An answer loses credit if it treats the collected fragments as final text, because previews are best effort and deltas may be shed under load.